**Which canvas do I subscribe to? Questions on the Zoom Video SDK for Windows**

The answers below reflect the guidance in the Zoom plugin's Windows Video SDK skill. A canvas is the `IZoomVideoSDKCanvas` object that the Canvas API subscribes to a window.

*I want to show a participant's video. Where is the canvas?*
It is on the user. Call `user->GetVideoCanvas()`, then `canvas->subscribeWithView(videoWindow_, ZoomVideoSDKVideoAspect_PanAndScan, ZoomVideoSDKResolution_Auto)`. The first argument is an `HWND`, and the result is a `ZoomVideoSDKErrors` value.

*Can I do the same for a remote screen share with `GetShareCanvas()`?*
No. The skill labels this line as wrong, since it won't work for remote screen shares:

```cpp
user->GetShareCanvas()->subscribeWithView(hwnd, ...);
```

Use the `IZoomVideoSDKShareAction` delivered to the `onUserShareStatusChanged` callback.

*Why do the two cases differ?*
A user has exactly one video stream but may have several share actions, which the skill calls multi-share. An `IZoomVideoSDKShareAction` represents one particular share stream and carries that stream's status, type and rendering interfaces.

*How should the share callback begin?*
It should check the action pointer and return if it is null, before reading anything from it:

```cpp
void onUserShareStatusChanged(IZoomVideoSDKShareHelper* pShareHelper,
                               IZoomVideoSDKUser* pUser,
                               IZoomVideoSDKShareAction* pShareAction) {
    if (!pShareAction) return;

    ZoomVideoSDKShareStatus status = pShareAction->getShareStatus();
}
```

*And where does the share canvas come from?*
It comes from the same object, through `pShareAction->getShareCanvas()`.